An IT coordinator at a marketing agency is preparing a short list of connections to set up for colleagues starting with Claude. She would like to begin with whatever other teams tend to pick first.

The Claude Marketplace has a "Most popular" list of plugins, meaning connections between Claude and a team's apps, data and tools. It describes them as "The plugins teams reach for first." The ten on the list are Google Drive, Gmail, Google Calendar, Microsoft 365, Canva, Slack, Notion, Atlassian, Figma and Supabase. They cover files, email, scheduling, design, messaging, workspaces, project tracking and databases. She can compare those ten names with the tools her agency already runs and add the matching plugins from claude.com/marketplace.